**Decision guide: private hostname or private IP address for an internal MCP server**

Self-hosted Claude Managed Agents connects to Model Context Protocol (MCP) servers, which provide agent tools, from within your own network. That placement removes the need for an MCP tunnel when an agent uses internal tools. A private address still has to be permitted explicitly, and there are two ways to do it.

**Choose a private hostname** when both of these are true:

* The name resolves to an address in `10.0.0.0/8`, `172.16.0.0/12`, or `192.168.0.0/16`.
* You control the name's DNS records.

Put the name in `mcp.allowed_hostnames`, repeat it without a port in `mcp.private_hostnames`, and apply the change. The DNS condition matters because the person who edits those records can steer your server toward other private addresses in your network.

**Choose a private IP address** when either of these is true:

* The MCP server sits in an address range other than those three.
* Someone else controls its DNS records.

Add the address to `mcp.allowed_hostnames`, apply the change, and write the address into the agent's MCP server URL. The certificate that the MCP server presents must include that address. This option has a risk of its own: your other allowed MCP servers can redirect requests to the listed address, so list it only if you trust them.

**For either choice,** ask who signed the host's certificate. If it was your own certificate authority, save the authority's certificate as `ca.pem` and give it to your server first. Allowing the host and applying that change come afterward.